A patent-landscape research agent is configured to leave raw search content out of its responses, yet some responses still contain complete results. The developer considers deleting the leftovers before continuing the conversation.

Those blocks are returned on purpose. On `web_search_20260318` and later, Claude's web search tool accepts `"response_inclusion": "excluded"`, which drops only the search blocks consumed by a completed code execution call in the same response. Two kinds of results are always returned in full, whatever the setting: results from direct calls, where Claude searches without going through code, and results from code execution calls that paused before completing.

The Messages API keeps these complete so that the application can send them back in the next request. The developer should retain them for that follow-up request, and the agent's parser should expect search blocks even with `"excluded"` set.